The kickoff, meaning how a Claude Managed Agents session is started, comes in two forms. An outcome kickoff supplies a rubric, a list of criteria that the harness grades the work against, and it is the default for a job producing one checkable deliverable: an artifact, a report, a PR or a dataset. A conversational kickoff fits interactive work, such as a chat surface or human-in-the-loop steering, and agents that answer a stream of questions or requests. In those sessions no outcome is defined per answer.